**Socket: dependency scanning inside Claude**

Socket is a plugin in the Claude marketplace, listed at claude.com/marketplace/plugins/socket and described there as the "Socket MCP server for scanning dependencies." A dependency is a package of outside code that a project relies on, and scanning one means checking that package for problems. The letters MCP stand for Model Context Protocol, the protocol on which the Socket server is built. Through it, the plugin brings real-time dependency scanning directly into Claude.

The marketplace listing says that users can audit packages from npm, PyPI, Cargo and more, that the audit happens right inside their chats with Claude, and that it takes zero setup. Those three package ecosystems are the ones given by name, and the words "and more" leave the list open without identifying the others.

When it examines a package, the Socket MCP server automatically evaluates it in four areas. The first is vulnerabilities and malware. Supply chain risks make up the second. A third area covers code quality and maintenance, and the last is license compliance. The evaluation therefore goes beyond security flaws and malicious code, because it also takes in how well a package is written and maintained and where it stands on licensing.